**`after_id` and `before_id` cursors**

`after_id` and `before_id` are the pagination cursors of the Claude API compliance endpoint `GET /v1/compliance/apps/chats`. `after_id` retrieves the next page and takes the `last_id` value from the most recent response. `before_id` retrieves the previous page and takes that response's `first_id` value.

```http
GET /v1/compliance/apps/chats?after_id={last_id}
GET /v1/compliance/apps/chats?before_id={first_id}
```

Clients should treat both values as opaque strings and not parse or interpret them, because the format may change without notice.